In the Claude Messages API, `tool_use` is the type of content block that represents a tool call in an assistant turn. It holds four fields: `type`, an `id` for the call, the `name` of the tool, and the `input` arguments. It need not be alone, since a text block can appear in the same turn. This assistant message, from a conversation with `claude-opus-5-6`, contains both:

```json
{"role": "assistant", "content": [
  {"type": "text", "text": "Let me check the weather."},
  {"type": "tool_use", "id": "toolu_abc123", "name": "get_weather", "input": {"location": "Paris"}}
]}
```